`choices[].finish_reason`, `choices[].index`, `choices[].message.role`, `choices[].message.content` and `choices[].message.tool_calls` are the five per-choice response fields that the Claude API's OpenAI SDK compatibility layer fully supports. This layer is Anthropic's way of letting an official OpenAI SDK call Claude models. The first two fields belong to the choice itself, and the other three are nested in its `message` object. Two other `message` fields, `refusal` and `audio`, are always empty.